**How long a foreground Bash command can run in Claude Code**

Two minutes is the default time a foreground Bash command gets in Claude Code. When Claude wants longer for a particular command, it adds the `timeout` parameter to that call, and the request is capped at ten minutes by default. Both numbers are adjustable in milliseconds. Raise the two-minute default with `BASH_DEFAULT_TIMEOUT_MS`, and raise the ten-minute ceiling with `BASH_MAX_TIMEOUT_MS`:

```bash
export BASH_MAX_TIMEOUT_MS=1200000   # 20 minutes
```

A default set above the maximum isn't cut down; it becomes the new ceiling.